Mei is about to pitch a new way to filter results inline on her marketplace's search page, and she isn't sure how to ask Claude what already exists. A pattern consistency audit in Claude Cowork fits, and this prompt covers it:

```
Before I propose a new inline-filter pattern for the search results page, find every surface in our product using something similar (chips, segmented controls, dropdown filters, faceted sidebars). For each, show a screenshot or Figma link, note which team owns it and how it performed (engagement or conversion if we have it). Tell me which pattern to reuse and why.
```

The prompt asks for every similar surface, a screenshot or Figma link for each, the owning team, performance where data exists, and a reasoned reuse recommendation. Mei points Claude at her working folder of design-system files and sends it.